**We run our company cards through Light and I spend a lot of time tidying up transactions. A colleague told me the Light connector lets Claude edit draft transactions as well as look them up. Is that true?**

Your colleague is right. The Claude marketplace listing for Light, the finance platform, says that once connected you can ask Claude to look up cards and card transactions and to edit draft transactions. The editing it describes applies to drafts. Four of the listed tools concern cards: `get_card_details`, `get_card_transaction_details`, `modify_draft_card_transactions` and `attach_card_transaction_receipt`. Claude uses the Light connector on your behalf, within your own account and permissions.